**Which tunnel edits need review ahead of a Kubernetes deploy?**

One group of edits to a Claude Enterprise MCP tunnel on Kubernetes has to be checked in advance, because watching the rollout comes too late to catch a mistake in it. These edits reach the running pods right away, and a wrong egress rule cuts the connections of those pods before a rollout check happens. The group consists of the egress policy and every other `networkPolicy` value, so go over any change to them first and deploy afterward.